Claude's current tokenizer arrived with Claude Opus 4.7, and it changed how much text a token count represents. On this tokenizer, 1M tokens corresponds to roughly 555k words or 2.5M Unicode characters. Claude models from before its introduction fit about 750k words in the same 1M tokens. All of these figures are approximations.